A developer building a newsletter CRM in TypeScript keeps a hand-written interface next to her schema and casts Claude's result to it. The two drift apart whenever she adds a field.

With structured outputs, where Claude's response follows a JSON schema, the TypeScript SDK can infer the type for her. She writes the schema inline in `jsonSchemaOutputFormat()` (from `@anthropic-ai/sdk/helpers/json-schema`), marks it `as const`, and passes it to `client.messages.parse()`:

```typescript
output_config: {
  format: jsonSchemaOutputFormat({
    type: "object",
    properties: {
      name: { type: "string" },
      email: { type: "string" },
      plan_interest: { type: "string" },
      demo_requested: { type: "boolean" }
    },
    required: ["name", "email", "plan_interest", "demo_requested"],
    additionalProperties: false
  } as const)
}
```

`response.parsed_output` then has the type `{ name: string; email: string; plan_interest: string; demo_requested: boolean } | null`, so her code has to allow for null. An imported or generated schema gets no such inference, and `parsed_output` is typed as `unknown`.